**Resumable Messages: supported models**

Resumable Messages, the Claude API beta (header `resumption-2026-10-08`) that lets a response pause and be resumed, supports 14 models. Grouped by family, they are:

- Fable: `claude-fable-5-2`, `claude-fable-5-1`, `claude-fable-5`
- Mythos: `claude-mythos-5-2`, `claude-mythos-5-1`, `claude-mythos-5`
- Opus: `claude-opus-5-6`, `claude-opus-5-5`, `claude-opus-5`, `claude-opus-4-8`
- Sonnet: `claude-sonnet-5-6`, `claude-sonnet-5-5`, `claude-sonnet-5`
- Haiku: `claude-haiku-5-5`